Autonomous AI agents now do real work at a manufacturing conglomerate, and the data security manager must show executives which data they touch and whether they stay within limits. Building reports from scratch each time is slow. IBM Guardium, one of the integrations available for the Claude Compliance API, helps organizations monitor data access and usage by agentic AI systems and helps keep autonomous activities within approved security boundaries. It offers ready-to-use templates, customizable policies, continuous audit workflows, and compliance reporting aligned to frameworks such as EU AI Act, AIDA, PCI, SOX, HIPAA, GDPR, and CPRA.

The Compliance API is available to Claude Enterprise plans and Claude Platform customers. In Claude Enterprise, only the Primary Owner can enable it, from Organization settings > API. An access key is then created and the organization is connected to the security platform.